To ask a user for at least one and at most two favorite colors, labeled by name with hex codes as values, a Model Context Protocol (MCP) elicitation form (schema version 2026-07-28) can use this array field:

```json
{
  "type": "array",
  "title": "Color Selection",
  "description": "Choose your favorite colors",
  "minItems": 1,
  "maxItems": 2,
  "items": {
    "anyOf": [
      { "const": "#FF0000", "title": "Red" },
      { "const": "#00FF00", "title": "Green" },
      { "const": "#0000FF", "title": "Blue" }
    ]
  },
  "default": ["#FF0000", "#00FF00"]
}
```

Values are in `const`, labels are in `title`, and the default array holds values. The field is an instance of `TitledMultiSelectEnumSchema`.